**Reference: the Ordinal connector's tools, grouped by verb**

The Ordinal connector for Claude, which lets Claude work in the Ordinal social media platform, lists 24 tools. All carry the `ordinal_` prefix, and each uses one of four verbs.

*create*
```
ordinal_create_idea
ordinal_create_post
ordinal_create_upload
```

*get*
```
ordinal_get_analytics
ordinal_get_linkedin_mention
ordinal_get_linkedin_profile
ordinal_get_post_version_content
ordinal_get_upload
ordinal_get_workspace_context
```

*list*
```
ordinal_list_amplify_engagers
ordinal_list_amplify_links
ordinal_list_approvals
ordinal_list_engagements
ordinal_list_linkedin_monitoring_comments
ordinal_list_linkedin_monitoring_mentions
ordinal_list_linkedin_monitoring_posts
ordinal_list_post_versions
ordinal_list_slack_boosts
ordinal_list_subscribers
```

*manage*
```
ordinal_manage_approvals
ordinal_manage_comments
ordinal_manage_engagements
ordinal_manage_idea
ordinal_manage_labels
```

A single capability often draws on several verb groups. Content planning is one case: the connector can capture ideas, search the content calendar, sort posts with labels and review a post's version history. The names tied to that work come from all four groups, with ideas under create and manage, labels under manage, and post versions under list and get.

Team review spans two groups. Claude can request approvals, track them and leave comments for teammates, and the associated names are `ordinal_list_approvals`, `ordinal_manage_approvals` and `ordinal_manage_comments`.

The tools named for Slack and Amplify all sit in the list group. The connector can boost posts to Slack and track Amplify links to see who engaged, and those features show up as `ordinal_list_slack_boosts`, `ordinal_list_amplify_links` and `ordinal_list_amplify_engagers`.

The list group is the largest, with ten tools. Get follows with six, manage has five, and create has three.